Conditional Access policies that require a compliant or managed device, or token protection, can be met in Claude Desktop on 3P when the operating system's identity broker issues the Entra ID token for Microsoft Foundry. On macOS that means Company Portal, and on Windows it means Web Account Manager. Linux devices cannot use this method. After adding the required redirect URIs to the Entra ID app registration, an administrator enables it by setting `inferenceFoundryAuthFlow` to `broker`.